**Mocking the token endpoint for Sign in with Claude. What does a successful response body look like?**

After your back end exchanges the authorization code at `https://auth.claude.com/v1/oauth/token`, a response for the scopes `openid email` looks like this:

```json
{
  "access_token": "EXAMPLE_ACCESS_TOKEN",
  "token_type": "Bearer",
  "expires_in": 3600,
  "id_token": "EXAMPLE_ID_TOKEN",
  "scope": "openid email"
}
```

Point your tests at `id_token`. That field holds the ID token, a JSON Web Token of claims about the user that Anthropic signs, and the sign-in relies on it once you have validated it. The `access_token` is present, but signing a user in doesn't need it. Because Sign in with Claude is a Beta Service, endpoints, parameters and behavior can change, and your mock may need updating.